**My refusal counter for Managed Agents keys on `stop_details`. Could it be undercounting?**

We chart refused turns per session, and I increment whenever `stop_details.type` is `"refusal"`.

**Answer:** It can miss some. In Claude Managed Agents (beta), `stop_details` is `null` on every turn that wasn't refused, but it can be `null` on a refused turn as well. Switching to `stop_reason.type` alone has the opposite gap, because a refused turn can report `"end_turn"` there.

Watch the session's stream for the `session.status_idle` event, which is how a refused turn ends, and read both fields on that event. Count the turn as refused if either `stop_reason.type` or `stop_details.type` equals `"refusal"`.